Mariana leads a three-person team building a remittance app that moves digital dollars between users, and she wants Claude to know the right patterns for payments and wallets before her developers start writing code. The Claude marketplace on claude.com lists a plugin for this kind of work, Circle Skills, whose stated aim is to "Ship stablecoin apps faster."

Its listing describes two parts. The first is a set of best-practice skills for four areas: payments in the stablecoin USDC, cross-chain transfers, wallets and smart contracts. The second is Circle's MCP server, which the listing says gives real-time SDK and documentation guidance. Mariana's app touches payments, wallets and transfers between chains, all of which fall inside that scope. She installs it from the listing page with the "Add to Claude" button.